EFS platform approval comes from your Anthropic account team and is requested after you link your Google Cloud projects. It applies to companies offering Enterprise Frontier Safeguards (EFS, beta) to their own customers on Claude models on Google Cloud (Google managed). Give the team your organization's name, say whether you'll use your own encryption key, and list the number of each project that will call Claude with EFS. This command prints a project's number:

```bash
gcloud projects describe PROJECT_ID --format='value(projectNumber)'
```

Accept the EFS terms for customer use when the team asks.